# Glossary: terms for diagnosing preserved thinking on the Claude API

**Preserved thinking.** The check, on Claude Fable 5.2, Claude Mythos 5.2, Claude Fable 5.1, Claude Mythos 5.1, Opus 5.5+, Sonnet 5.5+ and Claude Haiku 5.5, that a replayed `thinking` block still matches the `system` prompt, `tools` and messages recorded in its `signature`.

**`prefix_diff.py`.** A script that compares consecutive captured requests of one conversation and reports where already-sent content changed.

**Contiguous window.** The rule for which thinking blocks may be replayed: an unbroken run of the original sequence. Blocks can go from the start, the end or both. Removing one from the middle, or reordering, fails the block after the gap.

**`CHAIN-BREAK`.** The script's `!` line, printed when earlier turns come back with thinking blocks altered in a way the API rejects. It reports a break, never a mere warning, and it affects the exit status.

**Verdict.** The description attached to a `MISMATCH`, made of `kind`, `pattern`, `sections` and `changed_validated`, for instance `kind=system_changed; pattern=system_rerendered; sections=system; changed_validated=system.0`.

**`pattern`.** The verdict field that the script infers. It uses the API's words, but the API's own header overrides it in a disagreement.

**Name-keyed set.** How `tools` are compared. Position in the array has no effect.

**Unnamed deferred tool.** A `defer_loading` tool that no tool result, tool-search result or `tool_addition` has named yet. It stays out of the comparison until one of those names it.

**Threshold compaction block.** The point at which the check on `messages` restarts after the API's own threshold compaction. Messages ahead of the last such block are not compared, and the script says so when it compared from one.